**`plot_performance`: checking results before plotting**

`plot_performance` is a Python helper in the Claude Cookbook guide "Retrieval augmented generation" (published July 2, 2024) that charts the saved scores of retrieval augmented generation (RAG) methods. Before drawing, it validates every result loaded from JSON against five required metrics. A result that lacks any one of them is dropped with a printed warning. When nothing survives the check, the function prints a message and returns without a chart.

```python
required_metrics = [
    "average_precision",
    "average_recall",
    "average_f1",
    "average_mrr",
    "end_to_end_accuracy",
]
for result in results.copy():
    if not all(metric in result for metric in required_metrics):
        print(f"Warning: {result['name']} is missing some required metrics. Skipping.")
        results.remove(result)
if not results:
    print("No valid results remaining after validation.")
    return
```